Designing the "abort" dialog for a theater lighting-cue generator, a developer pencils in two buttons, "end politely" and "end now," and must describe what each does.

Self-hosted Claude Managed Agents (beta) backs both with `POST /v1/environments/{environment_id}/work/{work_id}/stop`. By default, the work item moves to `stopping`. The worker handling the session notices on its next lease heartbeat, cancels the in-flight tool calls and confirms the shutdown, and the item then becomes `stopped`. Passing `force: true` marks it `stopped` immediately, without that confirmation.

The second label would overpromise. A forced stop ends no in-flight tool call sooner, since the worker still learns of the stop on its next heartbeat. "Mark as stopped now" is the accurate wording. In either mode, a Python SDK worker can't cancel a synchronous custom tool defined with `@beta_tool`.